**curl for streaming a Managed Agents thread on Bedrock?**

*I have AWS credentials in my shell. How do I authenticate the call?*

Sign the request with AWS SigV4, using curl's `--aws-sigv4` option. This call streams a session thread's events in the Managed Agents beta on Amazon Bedrock:

```bash
curl https://bedrock.$AWS_REGION.amazonaws.com/anthropic/v1/sessions/$SESSION_ID/threads/$THREAD_ID/stream \
    -H 'anthropic-version: 2026-10-21' \
    -H 'anthropic-beta: managed-agents-2026-04-01' \
    --aws-sigv4 "aws:amz:$AWS_REGION:bedrock" \
    --user "$AWS_ACCESS_KEY_ID:$AWS_SECRET_ACCESS_KEY" \
    -H "x-amz-security-token: $AWS_SESSION_TOKEN"
```

The region appears twice, in the hostname and in the signing string, which ends in `bedrock`. Your access key ID and secret access key go to `--user`, joined by a colon, and the session token travels in the `x-amz-security-token` header. Set `SESSION_ID` and `THREAD_ID` to the session and thread you want.